**Q: Checking my understanding: if I write a specific date into the kickoff prompt of a Claude Managed Agents scheduled deployment, will every future run still see that same date?**

Yes. A scheduled deployment replays its `initial_events`, the kickoff events that start each run, verbatim every time it fires. A literal date written into that text therefore reaches the agent unchanged on every run.

For this reason, the CMA API reference in Anthropic's launch-your-agent skill says the kickoff text must use relative dates, such as "today" or "the last N days as of this run", and never a literal date. It also advises re-reading the kickoff text for hard-coded dates before sending the create request.